An estimator remembers giving a labor figure during setup months ago. Since then, IT has set a value in the session's environment. He would like to see both numbers side by side on his internal cost sheet.

The Claude for Manufacturing plugin tells its skills not to show that. When an `MFG_*` environment variable is set, a skill checks it by name, without printing it. Any value that the plant profile also holds for that rate is not used and not printed anywhere, the internal cost sheet included, whether as a comparison or as a conflict note.

The skill mentions only that the other value exists: *"labor rate from `MFG_LABOR_RATE`; the plant profile also holds one"*. The stated reason is that two numbers for one rate on the same sheet invite someone to pick the other.